`value`, in a header object of a Claude Tag `bearer` credential, holds the header's complete value. Any scheme has to be part of the text, so an `Authorization` header is written with `Bearer` in front of the token:

```json
{"name": "Authorization", "value": "Bearer YOUR_TOKEN"}
```

A leading or trailing space is not allowed. `bearer` is a Bundle credential type of the Claude Tag API, which is in beta and for Claude Enterprise organizations only.